**Q: Claude Platform on AWS replaces Claude on Bedrock, doesn't it?**

It does not. When Anthropic announced in its changelog that Claude Platform on AWS was generally available, it also stated that Claude on Amazon Bedrock remains available. The two exist side by side as ways for AWS customers to use Claude.

Claude Platform on AWS is the offering that provides the full set of Claude Platform features with AWS authentication, billing, and commitment retirement, meaning that payments count toward existing AWS commitments. Anthropic describes the difference between the two as who runs the service. Anthropic manages the infrastructure for Claude Platform on AWS, while AWS is the data processor on Amazon Bedrock.